**Q: Whenever I ask an AI about my experiments, the reply reads like a textbook summary. And when I do explain my project, I have to start over the next day. Why is it so generic?**

The Claude Academy course AI Fluency for Scientists (beta) gives a direct explanation: AIs tend to give generic answers unless they have context about your work.

Its unit "Give AI the context and goals it needs" addresses both of your complaints. It shows what an AI needs to know to be helpful, and how to make that context persist between sessions. You finish with an AI that already knows your research, your methods and your goals, along with five experiments to try with it.